# First request and resuming request, side by side

A turn that uses the Resumable Messages beta is made of nearly identical requests. The first one starts the turn. Each later one continues it with a resumption token, which the Claude API returns when it pauses a long response.

| Part | First request | Resuming request |
|---|---|---|
| Beta header | `resumption-2026-10-08` | `resumption-2026-10-08` |
| `resumption` | `{"type": "enabled"}`, no token | `{"type": "enabled", "token": ...}` |
| `messages` | The conversation | The conversation plus complete blocks, if any |
| Container ID | None from this turn yet | Sent if a response returned a `container` |

Outside those rows, alter only fields that are permitted to change between requests. A resuming request is due whenever `stop_details.resumption` has the type `available`. It can pause as well, and then the cycle repeats with that response's blocks and token.

This Python fragment shows the right-hand column. `client` is an `anthropic.Anthropic()` instance, `messages` is the list sent first, and `paused` is the final message of the first stream.

```python
resumption = None
if details := paused.stop_details:
    match details.type:
        case "max_tokens" | "server_timeout" | "pause_turn":
            resumption = details.resumption

if resumption and resumption.type == "available":
    if paused.content:
        messages.append({"role": "assistant", "content": paused.content})

    with client.beta.messages.stream(
        model="claude-opus-5-6",
        max_tokens=32768,
        messages=messages,
        resumption={"type": "enabled", "token": resumption.token},
        betas=["resumption-2026-10-08"],
    ) as stream:
        resumed = stream.get_final_message()
```

The `match` reads the token only for the three stop types where a pause can happen. The check on `paused.content` avoids appending an empty `assistant` message. The fragment resumes once and sends no container ID. If any response of your turn returned a `container`, add its ID next to the token.